Two half-written wrapper classes sit in a theatre box office's PHP codebase: one for passing staff instructions to an agent, another for approving actions that the agent holds. The developer has been hunting for a separate approval endpoint to finish the second.

Claude Managed Agents handles both through one PHP SDK method, `$client->beta->sessions->events->send($session->id, events: [...])`. Its `events` argument takes plain arrays as well as typed params objects.

```php
use Anthropic\Beta\Sessions\Events\ManagedAgentsUserToolConfirmationEventParams;

// A user message, as a plain array
$client->beta->sessions->events->send($session->id, events: [
    ['type' => 'user.message', 'content' => [['type' => 'text', 'text' => 'Update the matinee listings']]],
]);

// A tool confirmation, as a typed object; $event is the paused tool-use event
$client->beta->sessions->events->send($session->id, events: [
    ManagedAgentsUserToolConfirmationEventParams::with(result: 'deny', toolUseID: $event->id),
]);
```

A tool confirmation is the `allow` or `deny` answer to a tool call that paused for a decision. This code needs PHP SDK 1.0.0 or later; earlier versions require a `type:` argument on most `::with()` calls.